**Q: Did treating allocation failures and structural errors as the same thing ever cause real trouble, or is that rule in the Claude Code Migration Kit just caution?**

According to the kit's rulebook template, `templates/RULEBOOK.md`, it caused real defects. The template's error-recovery rule says those two kinds of return must not share one target construct, even when the original code uses a single sentinel like NULL, None or -1 for both.

In a migration the kit calls Run 2, the two were collapsed into one construct, and the port got wrong error positions. The template reports that the rule sweep that followed fixed three more sites. No test had covered any of those three.